The `javascript_exec` action, part of the browser toolset in the Claude API's beta Messages endpoint, runs its code in the context of the page. Code executed this way can reach three things: the DOM (the page's document structure), the `window` object, and the page's variables. For example, this input refers to `window` directly:

```json
{
  "text": "typeof window"
}
```